Waiting overnight won't bring new plugin changes into a Claude Team or Enterprise organization, because marketplaces never sync on a schedule. Two events trigger a sync. One is a push to the default branch of the repository, which counts only if **Sync automatically** is turned on. The other is a manual request in **Organization settings**, made from the marketplace's page or from its row menu under **Marketplaces**. The control for that manual request is labeled **Re-sync**, or **Check for updates** where the product shows that label.